It is the last week of the month, and a freelance accountant who keeps the books for several restaurants has a backlog: unsorted transactions, bank balances to check against the ledger, and a period that needs finishing. She asks whether any of this routine work can happen in Claude.

With the Intuit Accountant Suite plugin, listed in the Claude marketplace, it can. The listing names the tasks directly: categorize and match transactions, reconcile accounts, and close the books. Categorizing assigns each transaction to an account, matching pairs it with its corresponding record, reconciling checks that the accounts agree with outside statements, and closing the books finalizes the period. The plugin brings her client books into Claude, which is where this work then takes place. She chooses which actions need her approval, and completed work appears in a full audit log.